**Finding the right path to trust by hand in Claude Code**

To avoid guessing which path to trust, read the message Claude Code emitted when it skipped something in an untrusted folder. Skipped allow rules produce a warning on stderr. A helper that didn't execute produces a `headersHelper not run` line. A subagent hook or inline MCP server that was passed over leaves a line in the debug log. Each of these messages spells out the exact `projects["<path>"].hasTrustDialogAccepted` key, which you set to `true` in `~/.claude.json`.